Nine Claude models support up to 300k output tokens in a batch: Claude Haiku 5.5, three Sonnet models (5.5, 5, 4.6), and five Opus models (5.5, 5, 4.8, 4.7, 4.6). Claude Sonnet 5.6, Claude Opus 5.6, and Claude Fable 5.2 are absent from that group, and Claude Fable 5.2's stated maximum is 128K tokens on the synchronous Messages API. For the nine, the higher ceiling comes from a Message Batches API beta header:

```
output-300k-2026-03-24
```